A developer connecting a Claude 3 model to external tools can either name the tools the model should use or let Claude decide for itself. Anthropic presented this control on May 30, 2024 as a way to build more targeted and efficient applications. It shipped with the general availability of tool use, under the name forced tool use.